# Risk ranking: destroying Claude Managed Agents resources with Terraform

This ranking orders the Managed Agents types in the Anthropic Terraform provider by how far a `terraform destroy` reaches. It describes what happens when deletion protection isn't in the way: some resources have it, it is on by default, and while it is on, destroy ends in an error.

**Reaches other resources: `anthropic_beta_agent`.** The agent is archived for good, and the same permanent archive takes its deployments. Any deployment worth keeping must be moved to a new agent beforehand.

**Stops recurring work: `anthropic_beta_deployment`.** A deployment runs on a schedule. Destroying it archives it permanently, and the schedule ends with it.

**Removes history: `anthropic_skill`.** The deletion covers the skill and all of its versions, not only the latest.

**Removes one object.** `anthropic_beta_environment`, `anthropic_beta_vault`, `anthropic_beta_vault_credential` and `anthropic_beta_memory` (a memory document) are each deleted.

**Conditional: `anthropic_beta_memory_store`.** The store is deleted, with one exception: an archived store isn't.

## Who can trigger these outcomes with a login

On the Claude API, a login acts with its person's role. Destroying agents, deployments, vaults, vault credentials or environments requires a developer role or above, held either in the organization or in the workspace the login acts in. Workspace Limited Developer counts at the workspace level. Colleagues with the user or billing role can read those five kinds of resource, but the API turns down their attempts to create, change or destroy them. That role barrier doesn't protect memory stores and memories, because a login needs no developer role for them.